**Q: Exclusion criteria in the NIH-FDA protocol template: definition, and what do I write?**

The NIH-FDA Phase 2/3 clinical trial protocol template, which ships with the clinical-trial-protocol skill in Anthropic's anthropics/healthcare repository, defines exclusion criteria as characteristics that make an individual ineligible for study participation. Section 5.2 of your protocol needs two things in order. First, provide a statement that all individuals meeting any of the exclusion criteria at baseline will be excluded from study participation. Then list each criterion. The template's example opening line, which you can customize, reads: "An individual who meets any of the following criteria will be excluded from participation in this study:"